**What `{}` means next to an MCP extension identifier**

An empty pair of braces after an extension identifier in Model Context Protocol (MCP) capabilities says that the extension is advertised with no settings:

```json
"extensions": {
  "io.modelcontextprotocol/ui": {}
}
```

When the braces hold fields, such as `mimeTypes` for `io.modelcontextprotocol/ui`, their names and shapes come from that particular extension, since each one defines its own schema. Empty or filled, this value is called the extension's settings object.